Two developers on a wedding-planning app disagree about what speedier Claude Opus 5.6 responses cost on Google Cloud. One quotes $8 input and $40 output per million tokens. The other insists that Google decides the price.

Each is describing a different offering. The feature is fast mode, which gives up to 2.5x higher output tokens per second at premium pricing. On Claude Models on Google Cloud (Anthropic managed), Anthropic's fast mode prices for Claude Opus 5.6 apply: $8 and $40 per million tokens. On Claude Models on Google Cloud (Google managed), a partner-operated platform where the cloud provider sends the invoice, Google Cloud sets fast mode prices, including the one for Claude Opus 5.6.

To settle it, they check which offering the app uses. If it is Google managed, the number to budget with is at https://cloud.google.com/vertex-ai/generative-ai/pricing#claude-models.